**Media type bitmasks in Zoom RTMS**

Media types in Zoom Realtime Media Streams (RTMS) are bitmasks, according to the zoom-rtms skill in the partner-built Zoom Plugin for Claude. The skill lists these values:

```
Audio=1, Video=2, Share=4, Transcript=8, Chat=16, All=32
```

Several types are requested together by combining their values with bitwise OR. The skill's own example joins audio and transcript:

```
Audio+Transcript = 1|8 = 9
```